A "stop", in a Claude Managed Agents session with async tools (beta), halts the agent and usually leaves its scripts open. Scripts are the short code that the agent writes to call tools, and one is open until the server ends it or until its code has completed with no call lacking a result. The budget, a refusal, and many errors cause a stop.